Runway is available through the Claude Marketplace. Its listing labels it "Creative AI platform" and "Powered by Claude," and offers a "Request to buy" option. An organization that has an existing Anthropic commitment can apply that commitment to buying Runway. The listing also invites organizations to contact the team to find the right path for them.